**Spot the bugs: a faulty Claude tool-stream handler in Python**

The handler below consumes a stream from `client.messages.stream(...)` in the Anthropic Python SDK, for tools that set `eager_input_streaming` (fine-grained tool streaming, where input fragments arrive unvalidated). It has four defects.

```python
buf = ""
for event in stream:
    match event.type:
        case "content_block_delta":
            buf += event.delta.partial_json
            parsed = json.loads(buf)
error_content = '{"INVALID_JSON": "' + buf + '"}'
```

1. **No guards or keys.** Only deltas of type `input_json_delta` belong in the buffer, and each `tool_use` block needs its own string, stored under `event.index`.
2. **Parsing too early.** The fragments form the full input only when concatenated, so the parse belongs at `content_block_stop`.
3. **No parse guard.** The finished string is not guaranteed to be valid JSON.
4. **A hand-built wrapper.** Quotes and other special characters in `buf` go unescaped, which a JSON library would prevent.

The corrected version:

```python
tool_inputs: dict[int, str] = {}
for event in stream:
    match event.type:
        case "content_block_start" if event.content_block.type == "tool_use":
            tool_inputs[event.index] = ""
        case "content_block_delta" if event.delta.type == "input_json_delta":
            tool_inputs[event.index] += event.delta.partial_json
        case "content_block_stop" if event.index in tool_inputs:
            raw_input = tool_inputs[event.index]
            try:
                parsed = json.loads(raw_input)
            except json.JSONDecodeError:
                error_content = json.dumps({"INVALID_JSON": raw_input})
            else:
                print(f"Tool input: {parsed}")
```

The `try` branch attempts the parse, `except` deals with the raw string as invalid input, and `else` runs only when parsing succeeded. The string in `error_content` becomes the `content` of an error block whose other three fields are `"type": "tool_result"`, the call's `tool_use_id` and `"is_error": true`. A strict tool call whose block stays open receives no such block and is dropped from the next request.